# Architecture sketch: three endpoints, two thinking types on Claude Sonnet 5.5

A logistics product calls Claude Sonnet 5.5 on the Claude API from three endpoints. Each needs a thinking type: adaptive thinking, under which the model can think before answering, or `between_tools`, which removes up-front thinking.

## Tracking bot: `between_tools`

The bot looks up shipments with tools and runs with thinking off today. It moves to `thinking: {"type": "between_tools"}`, the lowest thinking setting that Claude Sonnet 5.5 has. Its effort level is fixed at `medium`. Any level up to `high` is accepted with this setting, while `xhigh` or `max` returns a 400 error.

## Surcharge calculator: adaptive thinking

This endpoint has no tools. It applies a pricing rule and returns JSON through structured outputs, so the response text is schema-matching JSON only and the model can reason nowhere but in its thinking. Under `between_tools`, a request without tools is answered with no thinking first, and accuracy on such tasks is lower. Adaptive thinking alone doesn't guarantee thinking either: Claude Sonnet 5.5 often answers multistep JSON tasks directly, particularly at `low` and `medium` effort, and can be less accurate when it does. The system prompt therefore ends with:

```text
Think the problem through before you answer.
```

The line makes thinking before the answer more frequent under adaptive thinking. It would change nothing in a tool-free `between_tools` request.

## Planner console: adaptive thinking

Dispatchers work at `low` effort and raise it to `high` for a hard routing question, using per-message effort (in beta). With `between_tools`, a per-message `output_config.effort` that differs from the level in effect returns a 400 error, so varying effort by turn requires adaptive thinking.